**What the bedrock-mantle endpoint offers: a feature overview**

Claude in Amazon Bedrock serves Claude through the Messages API at `/anthropic/v1/messages` on an endpoint named `bedrock-mantle`, which runs on AWS-managed infrastructure. The request shape is the one used with the Claude API, but the two do not expose an identical feature set, so the differences matter when planning an application.

On the supported side, `bedrock-mantle` handles prompt caching, thinking, citations and structured outputs. Resumable Messages works there as well, as a beta feature. Tool use is supported, and that includes five named tools: the Bash tool, the Browser use tool, the Computer use tool, the Memory tool and the Text editor tool.

The gaps fall into groups. The server-side tools are missing: code execution, web search, web fetch and advisor. Two input sources are missing too. An image or a document cannot be supplied as a URL source, and the Files API cannot be used. Three pieces of agent infrastructure are absent, namely Agent Skills, the MCP connector and programmatic tool calling. Five API endpoints are also unavailable on `bedrock-mantle`: Message Batches, Models, Admin, Compliance, and Usage and Cost.

A developer who wants an assistant that edits files with the Text editor tool, caches a long prompt and returns structured outputs can build it on `bedrock-mantle`. A developer whose design depends on the web search tool or on Message Batches cannot run that design there unchanged. For a feature named in neither group, read the Availability section on that feature's page, where this endpoint appears as Amazon Bedrock.